**Python SDK, Claude Opus 5.6, 400 error: `is bound to a different conversation`. Quick fix?**

A thinking block you sent back failed the prefix check, which the API reference calls the conversation check. Either content before the block changed, or a thinking block between others was omitted or moved. To recover, send `"drop_block"` on that conversation's later requests, using the beta header `thinking-binding-controls-2026-08-01`:

```python
response = client.beta.messages.create(
    model="claude-opus-5-6",
    max_tokens=16000,
    thinking={
        "type": "adaptive",
        "block_binding": {"prefix_mismatch_behavior": "drop_block"},
    },
    messages=messages,  # the affected conversation's history
    betas=["thinking-binding-controls-2026-08-01"],
)
```

The API drops the invalid blocks and the request succeeds. The setting acts only on the request that carries it. Dropping thinking has a cost, so limit it to the affected conversation, and don't send it everywhere to hide errors.